# How to run the Redis `SessionStore` example of the Claude Agent SDK (TypeScript)

The Redis example in anthropics/claude-agent-sdk-typescript is a reference `SessionStore`, an adapter that keeps session transcripts in Redis through the `ioredis` client. It is example code and is not maintained for production.

**1. Install and run the unit tests.** They use an in-process mock, so no Redis server is required.

```bash
cd examples/session-stores/redis
npm install                # or: bun install
npm test
```

**2. Run live conformance.** This step needs a real backend and is gated by `SESSION_STORE_REDIS_URL`.

```bash
docker run -d -p 6379:6379 redis:7-alpine
SESSION_STORE_REDIS_URL=redis://localhost:6379/0 npm run test:live
```

**3. Run the end-to-end demo.** It performs a `query()` plus resume round-trip against the SDK and requires `ANTHROPIC_API_KEY`.

```bash
SESSION_STORE_REDIS_URL=redis://localhost:6379/0 npm run demo
```

The sibling examples follow this pattern with other clients and variables. S3 uses `@aws-sdk/client-s3`, mock-backed unit tests and `SESSION_STORE_S3_*`. Postgres uses `pg` and `SESSION_STORE_POSTGRES_URL`, and its unit tests exercise only the constructor. The header of each `demo.ts` gives the matching `docker run` command and environment variables.

**4. Prepare Redis before production use.**

- Configure `maxmemory-policy noeviction`, or give the adapter a dedicated DB. Eviction drops session data silently.
- The adapter's lists have no size bound. If you need a TTL, add it with `EXPIRE` in a subclass.
- On Redis Cluster, keys that share a `{projectKey}:{sessionId}` prefix should land in one hash slot. Wrap them in `{...}` hash tags to get that placement.